**Checking spend is authorized separately from checking usage**

A finance analyst who wants an organization's spend on Claude Models on Google Cloud (Anthropic managed) calls this route:

```
GET /v1/organizations/analytics/cost
```

Permission to read usage figures does not unlock it, because `usageAnalytics.list` applies only to the two usage routes. Cost data has a permission of its own, named `costAnalytics.list`. If the analyst's access comes from a predefined role, that role has to be `roles/claude.admin`, since the User and Viewer roles leave the permission out.